**I need to walk our non-technical org owner through checking a channel. I only know the Claude Tag API field names. What will she see on screen?**

Have her open **Organization settings > Claude Tag** in claude.ai and go to the channel's page. The on/off boolean `enabled` is labeled **Enable Claude Tag in this channel**. For `reply_mode`, she should look for **How Claude participates**, and for `guest_policy`, **How should Claude work in channels with guests**.

The last ones are easy to match: `model` is **Model**, `environment_id` is **Environment**, and `instructions` is **Channel instructions**. As an organization owner she can change these there, and they are the same settings that you write through the Claude Tag API, which is in beta for Claude Enterprise organizations only.